# How Claude Code checks model access on Google Cloud's Agent Platform

Claude Code on Google Cloud's Agent Platform (formerly Vertex AI) runs *startup model checks*: at launch it tests whether your project can use the models it plans to run. Four rules govern these checks and what happens afterward.

**The starting model.** Launching on a specific Sonnet or Opus version, as in `claude --model claude-opus-4-8`, pins the matching alias (here `opus`) to that version for the session. Claude Code also skips the check for the default that your model replaces. An alias you pinned earlier keeps its version. A bare alias such as `opus`, or a model ID that Claude Code doesn't recognize, pins nothing.

**Memory of refusals.** A model that the project can't invoke may be remembered as refused on that machine for up to a day. After an administrator re-enables a current default model, start Claude Code at least ten minutes after the last check to get it back. `CLAUDE_CODE_SKIP_MODEL_ACCESS_MEMORY=1` turns this memory off.

**Allowlists.** On v2.1.287 or later, `enforceAvailableModels` in managed settings confines the checks and their fallback to the `availableModels` list. Entries are compared with the model IDs the checks would send to Agent Platform, so use those IDs:

```json
{
  "availableModels": ["claude-opus-4-8", "claude-sonnet-4-6"],
  "enforceAvailableModels": true
}
```

That list permits Opus 4.8 and Sonnet 4.6.

**Rejection after launch.** A model can become unavailable mid-session, for instance when an administrator disables it in Model Garden or it isn't served in your region. Claude Code then moves the session to another model and shows a message beginning `Switched to <fallback> because <model> is not available`. A fallback model chain, if you configured one, supplies the replacement instead. Without a chain, some sessions fail rather than switch, including pinned sessions and those still on the specific version they started on.